**Q: I'm scanning the MCP Extension Support Matrix and there's a group called "Platforms and gateways". What counts as one of those?**

That group holds platforms that manage or route connections between Model Context Protocol (MCP) clients and MCP servers. The matrix records which MCP clients implement which official extensions, and it sorts its entries by role. Host applications are apps where people use MCP servers directly, such as chat assistants, IDEs and coding agents. Developer tools are for building, testing and debugging servers. Frameworks and SDKs are libraries for building your own client or agent. If a product's job is managing or routing the client-to-server connection, "Platforms and gateways" is the category to check. The list is community-maintained.